Async tool calls follow a fixed order on the Claude Messages API, shown here for a supported model such as Claude Sonnet 5.5:

1. Claude calls the slow tool with a `tool_use` block.
2. Your app starts the work and sends a `tool_result` block with `status: "running"`.
3. Claude can make other calls and reply to the user, and then it waits or ends its turn.
4. The tool returns its output, and your app sends the outcome in another `tool_result` block.
5. Claude answers.